After moving a brewery's batch-notes assistant from a cluster to a virtual machine, its developer copies the token helper's config unchanged, and the agent socket path is now wrong.

For Idira Secure Workload Access (SWA) with the Claude API through Workload Identity Federation, spiffe-helper reads `helper.conf` and fetches a JWT-SVID, SWA's short-lived identity token. `agent_address` points at the SWA Agent socket: `/tmp/swa-agent/public/api.sock` on Kubernetes, `/run/swa-agent/api.sock` on VMs and bare metal. The VM version:

```text
agent_address = "/run/swa-agent/api.sock"
cert_dir      = "/run/swa-agent/anthropic"
daemon_mode   = true

jwt_svids = [{
    jwt_audience       = "https://api.anthropic.com"
    jwt_svid_file_name = "token"
}]
```

The other lines are identical on both platforms. The JWT-SVID lands in the `token` file under `cert_dir`. Confirm that the workload can read it, and that nothing else can, because any reader can call the Claude API as the workload.